After a pilot, a pharmacy inventory chatbot no longer needs its test workspace to write safety data to the company's Amazon S3 bucket. The developer wonders whether this is a small storage tweak or something larger.

It is larger. The bucket is customer-owned storage under Enterprise Frontier Safeguards (EFS), a beta feature of Claude Platform, and a workspace that stops sending Sealed Safety Data to the bucket leaves EFS.

To make the change in the Claude Console, the developer opens the workspace's Data retention page, selects any card other than **Enterprise Frontier Safeguards**, and saves. One side effect deserves attention: by default, the **Anthropic managed** card turns Anthropic Human Review back on. Before saving, the developer should respond to the workspace's open Safety Cases and wait until they close, since Anthropic might not read a response file otherwise.